**Briefing: Morning Consult in the Claude Marketplace**

Morning Consult appears in the Claude Marketplace as a plugin, an add-on that users attach through the listing's "Add to Claude" link. The listing's one-line description reads "Global market intelligence: brands, economy & politics," and it presents the plugin as a way to put Morning Consult intelligence to work in AI tools that teams already use.

*What can be asked.* Two bodies of material are in reach. The first is Morning Consult's syndicated data, which the listing divides into four kinds: brand, audience, industry, and economic. The second is custom research that the user has conducted with Morning Consult. Questions can range across the syndicated data alongside that custom work.

*How answers arrive.* According to the listing, answers are direct and on demand, so a team does not wait for someone to pull data manually. The listing names three kinds of work this supports: analyzing trends, comparing markets and consumer groups, and layering Morning Consult insights with internal data that is available in the user's AI environment. That last capability applies to internal data the AI environment has available.

*What backs an answer.* The listing states that every answer is grounded in real survey data and comes with sample sizes and methodology, meaning how many responses lie behind a figure and how they were gathered. It claims that this helps teams make faster decisions and get more value from data and research they already trust. These benefits are the listing's own description of the plugin.